An administrator named Sunil checked in a custom warning for hardcoded keys. It works in his Claude Code sessions, but a contractor with a bare Python install never sees it, and Sunil cannot add packages to that laptop.

His rule is in `.claude/security-patterns.yaml`, which extends the per-edit string match of the security-guidance plugin. The YAML forms of this file, `.yaml` and `.claude/security-patterns.yml`, require PyYAML to be importable, and the plugin does not install PyYAML. The plugin also reads `.claude/security-patterns.json`, which has the same schema and works on any Python install. Sunil converts the rule:

```json
{
  "patterns": [
    {
      "rule_name": "internal_api_key",
      "substrings": ["sk_live_", "AKIA"],
      "reminder": "Hardcoded API key prefix. Load credentials from the secret manager."
    }
  ]
}
```

The plugin itself still needs Python 3.7 or later on the contractor's `PATH`.